A code-review service accepts repositories in many languages, and its founder wants an agent to compile each submission before commenting. She expected to assemble a separate build image per language. A `cloud` environment in Claude Managed Agents (beta) gives the agent a sandbox where, alongside Python, Node.js and Ruby, these toolchains are pre-installed:

| Language | Version | Build and package tools |
| --- | --- | --- |
| Go | 1.27 | Go modules |
| Rust | Stable toolchain (rustup) | Cargo |
| Java | OpenJDK 21 | Maven, Gradle |
| PHP | 8.3 | Composer |
| C/C++ | GCC 13 and Clang | make, CMake, Ninja |

A Gradle project and a Cargo crate can therefore be handled in the same kind of sandbox without installing either toolchain. She should compare each repository's required version with these, and remember that self-hosted sandboxes contain only what her worker provides.